Grading accuracy up 20% and PDF-to-interactive-worksheet conversion accuracy up 15%: those gains followed a change of model at an education company, with the case study's results summary citing 15-20% higher accuracy. The new model was Claude 3.5 Sonnet, and a further 5% accuracy improvement came with Claude 3.7 Sonnet. Anthropic's case study reported these numbers for Pensive, which makes AI grading and tutoring tools for higher education.